One Azure vault holds keys for every service at a company that sells a knitting-pattern assistant built on Claude Platform. Its developer wants Anthropic to reach exactly one of those keys and isn't sure which role or scope to request.

For a customer-managed encryption key (CMEK), meaning your own Azure Key Vault key used by Claude, Anthropic's service principal (`anthropic-cmek-client-us`) gets the role **Key Vault Crypto Service Encryption User**. That role lets it read the key's metadata and wrap and unwrap other keys with it.

Assign the role on the individual key, not on the vault. In the Azure CLI, the scope passed to `az role assignment create` is the vault's resource ID with the key path appended:

```bash
--role "Key Vault Crypto Service Encryption User"
--scope "${VAULT_ID}/keys/<your-key-name>"
```

Here `VAULT_ID` comes from `az keyvault show --name <your-vault-name> --query id -o tsv`. The same grant serves Claude Enterprise.